A language-practice app has a brief system prompt and one-line exchanges. The developer sends a top-level `cache_control` on every request, yet the first few turns show no caching, and she wonders whether each tiny follow-up request is too small ever to qualify.

Her app uses message threads (Claude Messages API beta, header `message-threads-2026-08-12`), where a continue request holds only the new messages. The size that matters for prompt caching is the full conversation together with `system` and `tools`, not the few messages in one continue request. Until that total reaches the minimum cacheable length, nothing is cached.

Early uncached turns are expected for a short chat. She should keep sending the top-level `cache_control` on every request, since it is a fixed field of the thread.